Looking up a resource by either its ID or its name calls for a tool with two alternative arguments. Under the Model Context Protocol (MCP) 2026-07-28 schema, the `Tool` definition lists both strings in root-level `properties` and expresses the choice with `oneOf` branches that contain only `required`. This pattern is a composition input schema:

```json
{
  "name": "find_resource",
  "title": "Resource Finder",
  "description": "Find a resource by ID or name",
  "inputSchema": {
    "type": "object",
    "properties": {
      "id": { "type": "string", "description": "Resource ID" },
      "name": { "type": "string", "description": "Resource name" }
    },
    "oneOf": [{ "required": ["id"] }, { "required": ["name"] }]
  }
}
```